**Matching an API's token style to a Claude Tag credential type**

How an API wants to receive its secret decides which credential type an admin picks when adding a custom connector (a credential for an unlisted service) in Claude Tag. Most SaaS REST APIs take an API key or an OAuth bearer token, and those use **Bearer**. A service that authenticates with HTTP Basic authentication uses **Basic**. Some APIs don't read the token from a header and expect it inside the request body or in the query string; for those, the right choice is **Body parameter**.